**Q: We've run Grafana for years. Does Zoom QSS data only work with Splunk, so that we'd have to switch?**

No switch is needed. The QSS monitoring use case in the partner-built Zoom plugin for Claude says that data from Zoom QSS (Quality of Service Subscription) can be integrated with Splunk, Datadog, Grafana, custom dashboards and ITSM tools. Grafana is named right alongside Splunk. QSS data is delivered as webhook events, and the plugin's example handler forwards the metrics with a generic `dashboard.ingest(...)` call under the comment "Send to your monitoring dashboard", without tying that step to one vendor.